Finding a customer's record, pulling up what was ordered and then canceling that order are all tasks that a Claude-powered support agent can carry out within a conversation. Each task depends on live data or changes something for the customer. The capability behind them is tool use, in which Claude signals to your application that a tool should be used with the arguments it specifies. Developers who want to see the pattern laid out can follow the Anthropic cookbook recipe titled "tool use: customer service agent".